**A `success` validation result in a webhook catch-up**

`success` is the key validation result that can end your checks on a customer-managed encryption key during a catch-up, the routine review for missed organization webhook events (Claude API, beta). Begin by listing your keys, and validate every one. Where you received no event for a key and validation returns `success`, nothing further is needed, with one exception: keep investigating if Messages API requests fail.